**Does each RBAC Group come back with a single role name?**

*I planned to read one role string per group, something like a label I could print. Is that how the Claude API returns it when I list groups?*

No. In the example response of List RBAC Groups (`GET /v1/organizations/rbac_groups`), a group's roles appear in `role_ids`, which is an array of RBAC role IDs instead of a single name:

```json
"role_ids": [
  "rbac_role_016J8xVtKpDq3Wy9ZmN2hR4s"
]
```

The sample group, named `"Engineering"`, has one entry, yet the value is still an array, so parse it as a list of ID strings. You'll find `role_ids` on the group object inside the response's `data` array. The endpoint is in the beta organization part of the Claude API and serves Claude Enterprise organizations only.